Buckets and keys come earlier in the order than the workspace switch. An admin working in the Claude Console needs access (part one) and then storage buckets and encryption keys added as cloud resources (part two) before enabling the feature on a workspace (part three). Part four, a policy for new workspaces, may be skipped, and part five verifies the setup. That is the order for configuring Enterprise Frontier Safeguards (EFS), which is in beta on Claude Platform.